A school-timetable generator routes easy requests to a small model and difficult ones to a larger model. Before making every route reason through clashes first, the developer needs an allowlist of model IDs so that the router never picks one that can't do it.

The feature is thinking on the Claude API, and these models support it:

- Claude Haiku: `claude-haiku-5-5`, `claude-haiku-4-5-20251001`
- Claude Sonnet: `claude-sonnet-5-6`, `claude-sonnet-5-5`, `claude-sonnet-5`, `claude-sonnet-4-6`
- Claude Opus: `claude-opus-5-6`, `claude-opus-5-5`, `claude-opus-5`, `claude-opus-4-8`, `claude-opus-4-7`, `claude-opus-4-6`, `claude-opus-4-5-20251101`
- Fable: `claude-fable-5-2`, `claude-fable-5-1`, `claude-fable-5`
- Mythos: `claude-mythos-5-2`, `claude-mythos-5-1`, `claude-mythos-5`, `claude-mythos-preview`

Two of the IDs, `claude-haiku-4-5-20251001` and `claude-opus-4-5-20251101`, carry a date suffix that the allowlist should copy in full. Whichever model the router selects, its thinking is billed at that model's output token rate.